After a trade fair, an operations assistant at a packaging supplier has to clear out duplicate entries for prospective buyers. He is nervous about removing a real one by mistake, and his boss likes to know who changed what. The supplier uses the Supersei sales CRM, where such entries are called leads, and the assistant works through the Supersei CRM connector in Claude. The connector's marketplace listing says that deletes are two-step and that lead deletes go to a recycle bin. It also says that every change appears on the lead timeline, the lead's history in Supersei, with the user's name. Claude acts as the signed-in user, so the changes he asks for carry his own name where his boss can read them.